**Questions and answers on revising an Agent Skill's description**

*What are the steps of the optimization loop?*
The eval queries for the skill are divided into a train set, which guides edits, and a validation set, which shows whether edits generalize. Evaluate the current `description` on both sets, identify the failures in the train set, and revise. Repeat until all train queries pass or meaningful improvement stops.

*Can I show validation failures to an LLM that rewrites the description?*
No. Validation results stay out of the revision process whether a person or an LLM does the revising. Train failures alone guide the changes.

*How do I tell which direction to revise?*
Missed should-trigger queries point to a description that may be too narrow, so widen the scope or explain when the skill is useful. False triggers on should-not-trigger queries point to one that may be too broad, so say what the skill does not do or clarify its boundary with adjacent capabilities.

*Why not paste in the words from a failed query?*
Adding specific keywords from failures is overfitting. Address the general category or concept behind those queries.

*What if I am stuck after several iterations?*
Stop making incremental tweaks and try a structurally different description, with another framing or sentence structure.

*Is there a length to watch?*
Yes, the limit is 1024 characters. Descriptions tend to grow as they are optimized, so check each revision against it.

*Can the loop run automatically?*
The `skill-creator` Skill (https://github.com/anthropics/skills/tree/main/skills/skill-creator) automates it end-to-end. It splits the eval set, evaluates trigger rates in parallel, uses Claude to propose better descriptions, and produces a live HTML report to watch during the run.